`ANTHROPIC_BASE_URL` determines whether the `ant` CLI reliably reaches a self-hosted Claude Managed Agents server. When the variable is unset, `ant` can send a request to `api.anthropic.com` in place of that server. Passing or activating the `cma-server` profile, which terminal login writes, does not rule this out. A misdirected request takes along any key, secret, or other data that it contains. Setting the variable to the server's URL looks like this:

```bash
export ANTHROPIC_BASE_URL=https://cma.example.com
```